# Pull request: rebuild the EFS status sync around profile retrieval

**Context.** We offer Enterprise Frontier Safeguards (EFS) to our customers on Claude Platform, and each customer has a user profile. The old sync job listed all profiles, kept those with a newer `updated_at`, and copied their program data. That approach was wrong in three ways.

**What was broken**

1. Listing user profiles always gave us `programs.efs` as `null`, which our Python code saw as `None`. The status comes back when one profile is retrieved with `GET /v1/user_profiles/{id}`.
2. The `updated_at` filter skipped customers. An EFS status change doesn't always update that timestamp, so it can't tell us whom to check again.
3. One code path fell back to `programs.edc`. That field reports Enterprise Data Controls, which a platform can't offer to its customers, so it has no bearing on EFS. The fallback is deleted.

**What this change adds**

The webhook path handles `user_profile.program_status_updated`. The event holds no status, so the handler takes `data.user_profile_id`, calls `GET /v1/user_profiles/{id}` with it, and stores what `programs.efs` says.

The scheduled path retrieves profiles individually and exists because five kinds of change never produce an event:

- a move to `pending` caused by us marking a customer
- a decline of a user profile that has no EFS approval
- a change made before the webhook endpoint is registered, or while it is disabled
- a change whose last delivery retry fails
- the deletion of a user profile

**For reviewers.** Please check that no remaining code reads EFS status from a list response, and that the scheduled job doesn't narrow its candidates by `updated_at`.